After a customer-support bot for a furniture shop is moved to Claude Opus 5.6, its requests begin failing with status 400. The TypeScript code still carries old settings: one path turns reasoning off for simple questions, and another gives it a fixed token allowance for hard ones.

Both paths are rejected by the Claude API on this model. Claude Opus 5.6, Claude Sonnet 5.6 and Claude Opus 5.5 support adaptive thinking and no other thinking setting. Setting the `thinking` parameter to `disabled` produces a 400 error, and so does passing `budget_tokens`.

The repair is to send `thinking: { type: "adaptive" }` on both paths:

```typescript
const stream = client.messages.stream({
  model: "claude-opus-5-6",
  max_tokens: 64000,
  thinking: { type: "adaptive" },
  messages: [{ role: "user", content: "How do I tighten a wobbly table leg?" }],
});
```

Deleting the `thinking` parameter also works, since omitting it gives adaptive thinking on these three models.